**MCP extensions**

An MCP extension is an optional addition to the Model Context Protocol (MCP) specification. It defines a capability that goes beyond the core protocol. Extensions serve three kinds of functionality. Modular extensions cover distinct features, such as authentication. Specialized extensions carry things like industry-specific logic. Experimental extensions hold features that are being incubated and might be included in the core protocol later.